Before a two-day hackathon at a solar-installer software firm, the organizer sets aside an afternoon to hand-make a credential for each participant who will use Claude Code. The Claude Console won't let her create them in the Claude Code workspace.

The afternoon isn't needed. The first time a member of a Claude Platform organization signs in to Claude Code with their Claude Console account, Anthropic automatically creates a workspace named **Claude Code** and adds that member to it. Every member who signs in afterward is added the same way. At sign-in, Claude Code mints a per-user API key in this workspace.

Keys cannot be created in the Claude Code workspace manually from the Console. The organizer's instruction to participants is to sign in to Claude Code with their Console accounts.